`agents.update()` applies a change to an existing Claude Managed Agents (beta) agent without giving it a new ID. If the update alters the agent, a new version is created under that same ID. Which sessions run it depends on how and when they start:

- New sessions with no pinned version use the new version.
- Sessions that already exist keep the version they started with.
- Code that pins a version has to be changed to the new version before it picks up the edit.